**What is the top-level shape of the List Agent Versions response?**

*I'm writing a parser for `GET /v1/agents/{agent_id}/versions` and can't tell whether to expect a bare array or a wrapper.*

Expect a wrapper object. List Agent Versions, in the beta Managed Agents part of the Claude API, returns an object with two fields:

- `data` is an array of `BetaManagedAgentsAgent` objects. These are the versions of the agent you asked about.
- `next_page` is an optional string or null. It carries the opaque cursor for the next page, and it is null once no results remain.

Iterate over `data` for the versions. Because `next_page` is optional and nullable, have the parser tolerate a string, a null and a missing field.